Sending a message to Claude from the shell, authenticated by an `ant` CLI login rather than an API key, takes a single `curl` command. The body names the model, the token limit and the messages, while `ant auth print-credentials --access-token` supplies the access token for the `Authorization` header. No `x-api-key` header appears.

```bash
curl https://api.anthropic.com/v1/messages \
  -H "Authorization: Bearer $(ant auth print-credentials --access-token)" \
  -H "anthropic-version: 2026-10-21" \
  -H "content-type: application/json" \
  -d '{
    "model": "claude-opus-5-6",
    "max_tokens": 256,
    "messages": [{"role": "user", "content": "hi"}]
  }'
```

The request goes to the Messages API at `/v1/messages`.